The concurrent orchestration pattern in Anthropic's "Building Effective AI Agents" guide runs multiple agents simultaneously on one task, and those agents operate independently: they do not hand off results to each other. An individual agent might still invoke additional agents using its own orchestration approach. For choosing which agents run, the pattern supports two options. It can make deterministic calls to all registered agents, or it can select agents dynamically based on task requirements.